Scoring a 30-minute agent transcript can be handed to another agent acting as judge, provided the team has first turned its idea of "good" into a repeatable check. The result does the job of a manual reflection on the run, but in a form that is structured, graded and automatable. Anthropic's article about the Recon Agent, the autonomous cyber investigator that Outtake built with Claude Code and the Claude Agent SDK, gives this as its description of an eval.